**Q: We run Claude through Google Cloud. Is "Claude Models on Google Cloud (Anthropic managed)" just a new name for Vertex AI?**

No, they are two separate platforms. Claude Models on Google Cloud (Anthropic managed) is operated by Anthropic. Claude on Google's Vertex AI is the other offering, and Anthropic's docs call it "Claude Models on Google Cloud (Google managed)". The words in parentheses tell you which one you are looking at.

The difference matters when you check what is supported. A statement that a feature is or isn't available on Vertex AI describes the Google managed platform and doesn't carry over to the Anthropic managed one. For the Anthropic managed platform, start from what the first-party Claude API supports and then check that platform's own exceptions.